**Q: I only have a partial excerpt of a new regulation. I figure policy-diff will just fill in the rest from the web or from what Claude already knows?**

It is told not to do that without asking. The policy-diff skill in Anthropic's regulatory-legal plugin has a "no silent supplement" rule: if the regulatory text is partial or ambiguous and the fuller rule isn't available from the indexed source, Claude should stop and ask. It says what it has and what is missing, then offers four options: paste the full text, point it to the primary source, search the web with results tagged `[web search — verify]` that should be checked against the issuing authority before relying on them, or stop there. A lawyer, not Claude, decides whether to accept lower-confidence sources.